**Q: I exported a profile from Claude Desktop's Setup and found `disableDeploymentModeChooser` in it. I never set that. Where did it come from?**

Setup added it because of your Deployment mode. Claude Desktop v4.23118.0 (2026-11-05) changed profiles exported from Setup with Deployment mode set to Third-party only so that they also set `disableDeploymentModeChooser`. The purpose is to make earlier versions of Claude Desktop hide Claude.ai sign-in too. If some of your devices still run an earlier version, keep the key in the profile so that those devices hide Claude.ai sign-in.